**Q: I believe matter workspaces are off by default for in-house users of fto-triage. Right? What changes when they're on?**

Right. In Anthropic's claude-for-legal ip-legal plugin, the fto-triage (freedom-to-operate triage) skill treats disabled as the in-house default and uses practice-level context. When workspaces are enabled with no active matter, Claude is told to ask you to run `/ip-legal:matter-workspace switch <slug>` or say `practice-level`. Outputs go to:

```
~/.claude/plugins/config/claude-for-legal/ip-legal/matters/<matter-slug>/
```

Claude must never read another matter's files unless `Cross-matter context` is `on`. The skill notes that patent freedom-to-operate matters are particularly common candidates for clean-team or heightened confidentiality, and tells Claude to respect the confidentiality marking in the matter's `matter.md`.